Hobby beekeepers using a club's Java web app want to ask Claude about the club's hive-inspection handbook, a PDF. The developer needs to get the document to Claude and then point a message at it.

The Claude Files API handles this in two steps. The first uploads the PDF and returns a `FileMetadata` object holding the file's ID. The second builds a `DocumentBlockParam`, the document block used in a message, from that ID.

```java
import com.anthropic.models.files.FileMetadata;
import com.anthropic.models.files.FileUploadParams;
import com.anthropic.models.messages.DocumentBlockParam;
import java.nio.file.Paths;

FileMetadata meta = client.files().upload(
    FileUploadParams.builder()
        .file(Paths.get("/path/to/doc.pdf"))
        .build());

DocumentBlockParam doc = DocumentBlockParam.builder()
    .fileSource(meta.id())
    .build();
```

`meta.id()` links the two steps: the upload produces it and `.fileSource(...)` consumes it. The Files API is out of beta, so no beta header is sent; this needs Java SDK 2.56.0 or later. If the upload was given an expiry, a message referencing the expired file fails.